**The socket died halfway through the very first request of a turn. Where in the partial stream do I find the token to resume?**

It isn't there. In the Resumable Messages beta on the Claude API (header `resumption-2026-10-08`), a resumption token comes only at the end of a response. A first request that loses its connection never reaches that point, so it can't be resumed. Use the error recovery steps for streaming messages instead.

A resuming request is a different case, because you already hold the token you sent with it. If its response never arrives, send it again with that same token. The API bills each retry that it serves, and server tools can run again.